# Immediate and delayed failures when restarting a compacted thread

Threshold compaction (beta `compact-2026-01-12`) on a message thread (beta `message-threads-2026-08-12`) works on the Claude API, Claude Platform on AWS, and Claude in Microsoft Foundry. At the token trigger the API returns a `compaction` block holding a summary, and the client creates a new thread from that block. Mistakes in this flow surface at different times.

**Rejected at once with a 400 error**

- A request contains a `compaction` block but lacks the `compact_20260112` edit.
- The edit is sent to a model without threshold compaction support. Claude Opus 4.5, Claude Sonnet 4.5, and Claude Haiku 4.5 lack it.
- The create request uses a block whose `content` is `null` and carries the `compact-2026-09-04` beta header.

**Answered now, 404 error on the next continue request**

In this group the API serves the request without storing it.

- It might happen when the block is not in an `assistant` message with no messages ahead of it.
- It might happen when the request ends with an `assistant` message that holds anything besides the block.
- It does happen when a create request keeps the messages before a block that has a summary. The response gives no notice.
- With the `task-budgets-2026-03-13` beta header on the thread, the block might contain a value in `encrypted_content`. A create request with such a block is served but not stored. A conversation that needs task budgets should be sent without `thread`.

**No error at all**

Without the `compact-2026-09-04` header, a block with `content` set to `null` is ignored. The new thread then holds none of the conversation, and the API doesn't report it. Checking `content` before the create request prevents this case.